**Q: We've run SPIRE with the OIDC Discovery Provider for a while now. What's left to do on the SPIRE side before a service can call the Claude API through federation?**

Three things remain for Anthropic's Workload Identity Federation (WIF).

First, SPIRE Server's `jwt_issuer` setting has to match the discovery URL, since it becomes the `iss` claim in issued tokens. Second, the workload that calls the Claude API needs a registration entry. Third, that workload needs some way to fetch a JWT-SVID, SPIRE's signed JWT identity token, with the Anthropic audience, `https://api.anthropic.com`. You can request that audience through spiffe-helper's `jwt_audience` setting or in a `FetchJWTSVID` call to the Workload API.

Service accounts, federation issuers and federation rules are then created on the Anthropic side.